**I set a default model for our Claude Enterprise org, so I assumed everyone was locked to it in Claude Code. Then I saw a developer using a different one. Is the setting broken?**

It's working as designed. The organization default model, available on Claude Enterprise for members who sign in through claude.ai or the Anthropic API, decides which model a new session starts on. Members remain free to switch.

Two other controls cover what you probably wanted. An override on the default model can be turned on to return members to your default. To narrow the models that people can pick at all, use organization model restrictions, which disable individual models. Sessions on Amazon Bedrock, Google Cloud's Agent Platform, Microsoft Foundry, and Claude Platform on AWS ignore these admin controls.